**Questions and Answers About the Productivity Plugin**

*What is Productivity?*
It is a plugin that appears in the Claude marketplace. Its listing says that it manages tasks, plans your day, and builds up memory of important context about your work.

*Which tools does it sync with?*
The listing's summary names calendar, email, and chat. The full set of tools that you can connect has five entries: chat, email, calendar, knowledge base, and project tracker.

*How are those tools connected, and what does connecting them provide?*
You connect them via MCP, which is the connection method that the listing names for the plugin. Doing so brings two benefits, automatic action item discovery and task syncing.

*How does the plugin handle workplace shorthand?*
It has a memory system with two tiers, and that system teaches Claude the shorthand you use.

*Is there an example of that?*
The listing offers one as an illustration. If you say "ask todd to do the PSR for oracle", Claude is said to know exactly who is meant, what is being asked for, and which deal is involved.